**Incident review: a reminder feature breaks a Claude inventory agent**

*This review describes an illustrative scenario.*

**What the team wanted.** An inventory agent on the Claude API calls a stock-lookup tool. The team wanted Claude to list out-of-stock items first once each lookup finished.

**What shipped.** A new step rebuilt the latest assistant message before the follow-up request and added the reminder to the text of its `thinking` block.

**What happened.** Requests that continued the conversation after a tool call failed with HTTP 400 and the error type `invalid_request_error`. The message included:

```
`thinking` or `redacted_thinking` blocks in the latest assistant message cannot be modified
```

**Repair.** The rebuilding step was deleted. The agent now returns the whole assistant message to the API exactly as received, thinking blocks included, and appends the `tool_result` (the block holding the tool's output) after it. That ordering, with an unchanged message first and the result second, is the fix for this error.

**Where the reminder went.** The team still needed a home for the instruction, and compared two placements outside the tool result:

- A `user` turn following the `tool_result` block. Within a user message, `tool_result` blocks come before any text.
- A mid-conversation system message, which delivers system-level direction partway through a conversation. It is limited to supported models.

The team had not confirmed that its model supports mid-conversation system messages, so it chose the `user` turn. The lookup's `tool_result` lists the stock counts, and the sentence about out-of-stock items follows it as user content.